The compliance-tracking skill of Anthropic's Operations plugin, published in the GitHub repository anthropics/knowledge-work-plugins, divides compliance tracking into four components. They are the control inventory, the audit calendar, evidence management and gap analysis. Each component comes with three items describing what it holds or does, under the heading "Compliance Tracking Components".